**Couldn't check any sessions** can show on the risk detection page of a self-hosted Claude Managed Agents server when risk detection has reached its daily spend limit. The main message for this state is "Risk detection limit reached". The limit resets at 12:00 AM UTC. After that time, click **Run check** or let the daily check run. To remain under the limit, an administrator can select fewer agents.